Choosing a Zoom OAuth flow starts with the kind of application being built. A TV or IoT device, or a command-line tool, uses Device Code. A single-page app or mobile app uses Authorization Code + PKCE, while a user-facing web app uses plain Authorization Code. Bots, integrations and backend automation use Server-to-Server OAuth. This four-way mapping comes from the flow selection table in the authentication-flows guide of the partner-built Zoom plugin for Claude.